A surveyor understood a recurring problem in his field thoroughly but had never studied computer science and had no programmers to call on. He wanted to see whether people really shipped software from that starting point. The Builder stage at Code with Claude London: Extended, on 20 May 2026, was devoted to working demos, real code and the techniques behind each.

Anthropic's stated premise for the stage was that shipping real software no longer takes a CS degree or an engineering team. What it takes, in Anthropic's words, is "a problem you understand and the will to solve it." One scheduled session was "How I used Claude Code to build an AI road appraisal tool," by Philip Kyeyune Kazibwe of the Centre for Infrastructure.